**How do Anthropic's own security analysts search their logs, and can anyone check what the AI looked at?**

According to Michael Moore, Anthropic's Cybersecurity Lead, human analysts at Anthropic can query all security-critical logs in natural language. On the second question, he says each investigation can be audited for exactly what Claude examined. Moore describes this practice in "Seven security projects for defenders to start now," published December 18, 2026. It appears under the article's first project, building observability that agents can use, where he also advises giving each agent its own identity and limiting it to the sources it needs.